"Where are all our Plugins coming from?" the head of IT at a design agency asks on Monday morning. He knows the agency maintains its own collections, and he suspects that several designers have set up personal ones as well. He wants a single inventory.

List Plugin Marketplaces, a beta organization endpoint in the Claude API, returns that inventory. A plugin marketplace is where Plugins live, and the call looks like this:

```
GET /v1/organizations/plugin_marketplaces
```

The result covers two kinds of marketplace: the organization's own and the personal ones belonging to its members. That means the designers' personal marketplaces show up alongside the agency's. Entries are ordered newest first, so whatever was added most recently appears at the top of the list.